After restoring a database backup of self-hosted Claude Managed Agents, a worker credential that you had shut off may be valid again, while one that you issued recently may no longer exist. Both follow from the restore rolling worker authentication back to the moment of the backup. Fix the first case by repeating the revocation with `cma-server-admin revoke-key`. Fix the second by giving your own workers a replacement from `cma-server-admin mint-key`. The credentials in question are called environment keys.